**Design note: a transcript viewer for Anthropic SDK span content**

This viewer renders Claude conversations from OpenTelemetry spans produced by the Anthropic Python SDK with `traces.content_mode` set to `content`. The tracing feature is in beta.

**Input format.** The viewer reads `gen_ai.system_instructions`, `gen_ai.input.messages` and `gen_ai.output.messages`. All three are JSON strings and must be parsed first. They use the OpenTelemetry GenAI conventions' message format, so a Messages API renderer cannot be reused unchanged. Messages have a `role` and a list of `parts`, and each part is typed:

```json
[{"role":"user","parts":[{"type":"text","content":"Why is the sky blue?"}]}]
```

**Part types.** The viewer switches on `type`.

| Messages API block | Part in the span |
|---|---|
| `text` | `{"type": "text", "content": "..."}` |
| `thinking` | `{"type": "reasoning", "content": "..."}` |
| `tool_use`, `server_tool_use`, `mcp_tool_use` | `{"type": "tool_call", "id", "name", "arguments"}` |
| `tool_result` and server tool results | `{"type": "tool_call_response", "id", "response": [...]}` |
| `image`, `document`, anything else | `{"type": "anthropic_image"}` and so on |

Two gaps shape the interface. A thinking block loses its `signature` field. Images, documents and other blocks are recorded by type only and never with their data, so the viewer draws a labeled placeholder.

**Incomplete transcripts.** Span content is capped at 750,000 bytes by `traces.max_content_bytes`. An oversized conversation keeps its latest turns, the ones you debug, while the system prompt and the earliest messages are removed first. The viewer shows a banner whenever `anthropic.content.truncated=true`. A backend with small field limits requires a lower cap, such as `{"traces": {"max_content_bytes": 50_000}}` for the 64 KB fields in Honeycomb.